Keep-tail compaction with the Claude Python SDK (beta) slices the history, summarizes the older slice, and rebuilds the history if compaction succeeded. Here `client` is `anthropic.Anthropic()`, `KEEP_TURNS` is the number of user-plus-reply pairs to keep, and `SYSTEM` is the conversation's system prompt.

```python
split = -2 * KEEP_TURNS
older, recent = history[:split], history[split:]
summary = client.beta.messages.create(
    model="claude-opus-5-6",
    max_tokens=16000,
    system=SYSTEM,
    betas=["compact-2026-09-04"],
    messages=older,
    compaction={"type": "summarize"},
)
if summary.stop_reason == "compaction":
    history = [{"role": "assistant", "content": summary.content}, *recent]
```